**Excluding a tool's results as a source of fetchable URLs**

When an agent's web_fetch configuration leaves out URLs from certain web_search or web_fetch results, the excluded tools appear as a list of at least 1 and at most 128 entries with no repeated names. Excluding nothing cannot be written as an empty list, because that is rejected; the "all" variant covers that case. The `anthropic_beta_agents` data source of the Anthropic Terraform provider exposes this exclusion list, read-only, under `items.tools.agent_toolset_20260401.configs` as:

```
web_fetch.url_sources.server_tool_results.except.tools
```